An editor at a publishing house could do something in Claude on Monday and can't on Wednesday, although she still holds the same custom role. Chidi, the administrator, guesses that the role itself was trimmed.

He queries the Claude Compliance API activity feed for `rbac_role_permission_removed`, which records that a permission was removed from an RBAC (role-based access control) custom role:

```
GET /v1/compliance/activities?activity_types[]=rbac_role_permission_removed
```

Each record has `role_id`, `action` (the action that was permitted on the resource), `resource_id` and `resource_type`, along with an `actor`. Chidi matches `role_id` to the editor's role. A request records one activity per permission it asks to remove, including any that the role already lacked, so that a retry leaves a complete audit record. A record therefore doesn't prove that the role held the permission just beforehand.